**Removed text can survive in Claude's stored reasoning**

Taking a secret, personal data, or an injection out of your messages doesn't finish the cleanup on Claude API models with preserved thinking, such as Claude Sonnet 5.5. Reasoning produced afterward may echo the text in a form you can neither inspect nor change. The `"drop_block"` option doesn't solve it, since your saved history would still hold those blocks. Find where the text first appeared, and delete each later `thinking` and `redacted_thinking` block. Text that sat in `system` or `tools` means none of those blocks can remain.